**`:"agent.tool_use"`, `:"agent.mcp_tool_use"` and `evaluated_permission` (Ruby SDK)**

In a Claude Managed Agents (beta) event stream, `:"agent.tool_use"` and `:"agent.mcp_tool_use"` events report tool calls, and `event.name` gives the tool's name. Their `evaluated_permission` field shows whether the call is waiting: the value `:ask` means it is paused for your decision. Two permission policies lead there, namely `always_ask`, and `auto` when it reached no determination.

```ruby
# inside stream.each do |event|
case event.type
in :"agent.tool_use" | :"agent.mcp_tool_use"
  puts "\n[Using tool: #{event.name}]"
  puts "paused for a decision" if event.evaluated_permission == :ask
else
  # ignore other event types
end
```